A developer at a recruiting agency has Zoom app credentials but doesn't know where to send them or what the request body should hold in order to get access for his server. The `getToken` function in the Zoom plugin's Server-to-Server OAuth with Redis example, part of Anthropic's knowledge-work-plugins repository, shows the request.

It sends a POST to `https://zoom.us/oauth/token`. The body has two fields, `grant_type` set to `'account_credentials'` and `account_id` set to `ZOOM_ACCOUNT_ID`, a value read from the environment. The example builds that body with the `query-string` package, imported as `qs`:

```javascript
qs.stringify({
  grant_type: 'account_credentials',
  account_id: ZOOM_ACCOUNT_ID
})
```

Since the body is form-encoded, the request's `Content-Type` header is `application/x-www-form-urlencoded`. If the request fails, `getToken` throws an error that begins "Token request failed:", followed by Zoom's message when the response has one, or otherwise the error's own message.